`review_expiry_days` is the Terraform value that sets when Safety Case files and your team's responses expire in a customer-owned Amazon S3 bucket for Enterprise Frontier Safeguards (EFS), a beta feature. It has to be passed on every apply. Any apply that leaves it out goes back to the default, 2,555 days, so setting a custom number once isn't enough to keep it.